With a fixed page limit and one week left, a catering company's owner has to decide which parts of her proposal deserve the most work. She enjoys describing how her team is managed and finds the history of past contracts dull.

The grant-rfp-writer skill in Anthropic's small-business plugin points her to the solicitation's evaluation section, which it treats as a published scoring rubric. Pages and effort should go to the most heavily weighted parts. According to the skill's gotchas file, writing the interesting section instead of the valuable one "loses by a margin that reallocating the effort would have covered."

Its bad example is eight polished pages on a management plan worth 10 points and two thin pages on past performance worth 30 points. The good example begins by writing out the weights:

```
Scoring: technical 40, past performance 30, key personnel 20, price 10.
```